**A clean prompt is only half of the preparation**

Rewriting stale instructions still leaves a Claude cost search exposed if the request itself carries settings from an earlier API era. Those settings travel with every call and skew each model or effort comparison that follows. An old thinking configuration is one example: depending on its form, it can be rejected or can inflate cost. So before recording results, go through each request parameter and verify it against what the Claude API currently supports. This request config audit is the companion to `prompt-audit`.